A crossword-construction tool routes grid filling and clue writing to two Claude models, each with its own prompt, inside one conversation. The developer would like mismatched reasoning to be discarded rather than have the request fail, and reaches for a setting that does this.

On the Claude API that setting is `prefix_mismatch_behavior`, which governs preserved thinking's prefix check on whether the history before a replayed `thinking` block is unchanged. Its `"error"` mode makes an edit loud with a 400, and `"drop_block"` drops the block. The condition to verify first is the thinking configuration: `"drop_block"` needs `adaptive` thinking.

If the affected model's requests use `adaptive`, set `"drop_block"` on them. If they do not, the option is unavailable, and the crossword tool should move to one shared `system` and `tools` and delete all earlier thinking a single time.